**`external_key_changed`, `storage_changed_concurrently` and `workspace_changed_concurrently`**

`external_key_changed`, `storage_changed_concurrently` and `workspace_changed_concurrently` are the three endpoint-specific error codes that the Claude API's beta Update Workspace endpoint (`POST /v1/organizations/workspaces/{workspace_id}`) returns with HTTP status 409. Each one is a value of `error.details.error_code` in the response body. The two that end in `_concurrently` report that another request changed a storage setting or the Workspace.